**Retiring a hand-tuned reasoning allowance**

A malware analysis tool built on an earlier Claude model guesses how hard each sample is and assigns a fixed number of reasoning tokens. The developer, whose organization is now verified for Claude Mythos 5, wonders how to carry that heuristic over.

The old approach is extended thinking, the manual mode on earlier models in which the developer sets `budget_tokens`. Claude Mythos 5 uses adaptive thinking instead: the model itself decides how much to think. On Claude Mythos 5 adaptive thinking is always on, so it applies to simple samples and hard ones alike.

The control left to the developer is the effort parameter, which steers how much the model thinks. On the Claude API, effort defaults to `high` for Claude Mythos 5, and a request that leaves it unset runs at that level. The token-guessing heuristic can give way to a choice of effort.